**Q: Which field tells me the model that took over after a server-side fallback, and can a message thread switch to it permanently?**

Look in the response's `usage.iterations` for the `fallback_message` entry, which names the model that answered. The existing thread can't switch, because a message thread (a Messages API beta, header `message-threads-2026-08-12`, that stores the conversation on the server) keeps one model and doesn't store a fallback model's response.

Open a new thread instead. Send a create request (`"thread": {"type": "create"}`) with the full conversation from your own copy, set `model` to the model in that `fallback_message` entry, and leave `fallbacks` out. On the Claude API, `fallbacks` goes on every request of a thread or on none, so omit it from the new thread's continue requests too. Adding it later is a 400 `thread_fingerprint_mismatch`.